**`a PreModelSwitch hook failed before answering` and the cancelled-hooks variant (Claude Code)**

Claude Code gives two reasons for a model switch blocked by an unfinished hook run: `a PreModelSwitch hook failed before answering` and `PreModelSwitch hooks were cancelled (the control stream closed) before answering`. A PreModelSwitch hook approves or refuses a requested model change, and both messages mean the run ended without a verdict. Claude Code doesn't treat that as approval, so the session keeps its current model. Run `claude --debug` to see what failed, then switch again.